Wei, a research engineer, removed the two-step Ctrl+X shortcuts she kept hitting in Claude Code's chat input. Pressing Ctrl+X still leaves the app waiting for a second key.

The cause is how Claude Code keybindings treat chord prefixes. A chord is a keystroke sequence such as `ctrl+x ctrl+e`, and its first keystroke is the prefix. When only some chords on a prefix are unbound, pressing it still enters chord-wait mode for the bindings that remain.

The prefix becomes available as a single-key binding once every chord sharing it is set to `null` in `~/.claude/keybindings.json`. A chord in any active context keeps the prefix reserved, so each one must be unbound in the context that defines it. Wei has to clear all the `Chat` chords and also those elsewhere. For example, `ctrl+x ctrl+b` belongs in a `Task` block:

```json
{
  "context": "Task",
  "bindings": {
    "ctrl+x ctrl+b": null
  }
}
```